# Support thread: "My requests started failing after I made everything strict"

**Developer:** My Python agent on `claude-opus-4-7` kept crashing because a handler got `"2"` where it needed `2`, and sometimes a required field was missing. I looped over my whole tool list and set `"strict": True` on every entry, computer use included. Now the Claude API rejects the request. Is my model too old?

**Reply:** The model is fine. Among 4-series models, strict tool use works on `claude-opus-4-8`, `claude-opus-4-7`, `claude-opus-4-6`, `claude-sonnet-4-6`, `claude-opus-4-5-20251101` and `claude-haiku-4-5-20251001`.

You also picked the right feature. Incompatible types and omitted required fields are what can happen with non-strict tools, and strict tool use exists to make tool inputs follow your JSON Schema when the stop reason is `tool_use`.

The loop is the cause. `computer_toolset_20260801` (computer use) does not accept `strict: true`, and neither does `browser_toolset_20260801` (browser use). A request with the flag on either entry is rejected. Skip those entries and flag your own tools.

To confirm your setup in isolation, run a small request with one strict tool:

```python
client = anthropic.Anthropic()

response = client.messages.create(
    model="claude-opus-5-6",
    max_tokens=1024,
    messages=[{"role": "user", "content": "What's the weather like in San Francisco?"}],
    tools=[
        {
            "name": "get_weather",
            "description": "Get the current weather in a given location",
            "strict": True,
            "input_schema": {
                "type": "object",
                "properties": {"location": {"type": "string"}},
                "required": ["location"],
                "additionalProperties": False,
            },
        }
    ],
)
print(response.content)
```

Swap in `claude-opus-4-7` as the `model` value to repeat the check on the model you deploy.